**`Bypass permissions was requested at launch and ignored`**

`Bypass permissions was requested at launch and ignored` is a Claude Code notice that can appear on a session dispatched from an agent view (research preview) opened with `←` from a session in `bypassPermissions` mode. The new session starts in Manual mode instead of inheriting `bypassPermissions`. It happens when your acceptance of the bypass disclaimer is recorded only in `.claude/settings.local.json` or a `--settings` file. Either continue in Manual mode or add that acceptance to `~/.claude/settings.json`.